**What does the list of tasks cover?**

*Claude pulled up last night's scheduled run when I asked from the home screen, but it couldn't in a chat. Why the difference? Claude Desktop on 3P.*

In Claude Desktop on third-party (3P), runs of scheduled tasks are found by Claude's list of tasks, and Claude can use that list only in a task. With Unified Claude, conversations that start from the home screen are usually tasks, which fits what you saw.

The list finds tasks and runs of scheduled tasks, but not chats or archived sessions. It also doesn't keep projects apart. Claude's other method, the search, works in chats too and keeps projects apart, but it doesn't find scheduled runs.